Success strings for the Claude API memory tool are the confirmations your application puts in a `tool_result` block after completing a write that Claude requested. The recommended set is:

```text
create:       File created successfully at: {path}
str_replace:  The memory file has been edited.
insert:       The file {path} has been edited.
delete:       Successfully deleted {path}
rename:       Successfully renamed {old_path} to {new_path}
```

`str_replace` adds more than the sentence: a snippet of the edited file, with line numbers, follows it. Claude reads whatever text the result holds, so different wording is allowed.